**Express authorization versus eligibility**

Two different gates control whether a Covered Model (a Claude model with a 30-day retention requirement) can run on the Claude API under the older zero data retention arrangement. For Claude Opus 5.6, the gate is the organization's eligibility, which has to be checked. For versions 5, 5.1 and 5.2 of Claude Fable and Claude Mythos, the gate is express authorization from Anthropic, and without it they are unavailable. The arrangement in question is legacy zero data retention, or Legacy ZDR.